A dashboard widget at a customer-survey company is supposed to show how much token capacity is left, but it has been blank since the backend started using Claude in Microsoft Foundry. The widget parses response headers, and every value it looks for comes back missing.

The parser is not broken. Foundry responses omit Anthropic's standard rate limit headers, all nine of these:

- `anthropic-ratelimit-tokens-limit`
- `anthropic-ratelimit-tokens-remaining`
- `anthropic-ratelimit-tokens-reset`
- `anthropic-ratelimit-input-tokens-limit`
- `anthropic-ratelimit-input-tokens-remaining`
- `anthropic-ratelimit-input-tokens-reset`
- `anthropic-ratelimit-output-tokens-limit`
- `anthropic-ratelimit-output-tokens-remaining`
- `anthropic-ratelimit-output-tokens-reset`

On Foundry, rate limiting is managed through Azure's monitoring tools instead. Azure Monitor, for example, tracks API usage, latency and error rates. If the backend exceeds its limit, it receives `429 Too Many Requests` and should retry with exponential backoff.